**If-Then Rules for EFS Availability**

Enterprise Frontier Safeguards (EFS) is in beta, and Anthropic's approval alone does not guarantee it. These rules apply to a company applying from a software vendor's link in the Verification Portal, Anthropic's site for program applications.

- **If the vendor does not support EFS,** approved requests through that vendor do not get it. Where the vendor does support it, the approval still extends only to the company's internal use, and the company confirms this in the application.
- **If HIPAA readiness is turned on for an organization,** that organization cannot get EFS.
- **If an organization processes protected health information (PHI),** accepting the terms on Claude Platform does not give it access. Having a Business Associate Agreement (BAA) with Anthropic leaves this rule unchanged.
- **If the company has a BAA,** EFS is currently unavailable on two platforms: Amazon Bedrock and Claude Models on Google Cloud (Google managed).
- **If the company has a BAA and also Legacy Zero Data Retention (ZDR),** EFS belongs in a new organization. The company should not confirm that its existing organization is free of PHI, whether in the portal or through its account team.
- **If the company takes part in the Cyber Verification Program,** it can use EFS alongside that program. Those requests are still excluded from the data retention exemption, the other benefit a vendor's link can provide.
- **If the company uses any other Anthropic access program,** it should tell its Anthropic account team or Anthropic support which programs its organizations use, because some cannot be combined with EFS.